**Multiple bash tool calls: order, session and reply**

Bash tool calls do not always arrive one at a time. A single Claude API response can contain several `tool_use` blocks, each naming a shell command for the application to execute. Three rules govern how an application that implements `bash_20250124` handles them: run the commands in the order they appear, run them all in the same bash session, and return every result together in one `user` message.